Local session transcripts from the Claude Compliance API record sessions that ran on users' machines in Claude Enterprise organizations. They never include thinking blocks. Tool definitions and MCP server configuration are not part of the transcript either. What the messages endpoint does return is user prompts, assistant text, tool calls and the text portions of tool results.